**Which limiter types land in an inherited listing?**

*Suppose a Claude workspace overrides a limiter type that our organization has no value for. Does `include_inherited=true` drop it, since there's nothing to inherit?*

It stays in the entry. On the Rate Limits API's workspace list endpoint, `/v1/organizations/workspaces/{workspace_id}/rate_limits` (Admin API credentials required), the flag makes each entry's `limits[]` the union of two sets: every limiter type the organization has a value for on that group, and any type the workspace overrides. Each type is listed once. The workspace's stored override is shown where one exists, and the organization's value is shown otherwise. For an override with no organization-level counterpart, `org_limit`, the organization's value for the same limiter, is `null`.